The RTMS 5-Minute Preflight Runbook, a file in the partner-built Zoom plugin of anthropics/knowledge-work-plugins, includes a check on connections and heartbeats for Zoom RTMS integrations. It says to track one active connection per stream or session reference, to handle the heartbeat ping/pong as the protocol specifies, and to implement a reconnection strategy explicitly. Its warning for this check reads: "No heartbeat handling means unexpected disconnects."